At the end of each quarter Olu, a budget owner at a software consultancy, tries to work out how much each team spent on Claude. He does it by hand in a spreadsheet, matching developers to teams, and wishes the company's Claude apps gateway recorded spending that way to begin with.

The gateway can log spend by group. An administrator turns this on with `billing_group_tag`, an optional field in the `admin` block of `gateway.yaml`, the YAML file that configures the deployment. The value is a short label, such as `team`.

```yaml
admin:
  billing_group_tag: team
```

The field requires v2.1.327 or later, so the administrator checks the version before adding it. Since the gateway reads `gateway.yaml` once, at startup, the setting applies the next time it starts with `claude gateway --config /path/to/gateway.yaml`.